For a sports club's membership portal, a volunteer developer needs to get the annual report into Claude and record two things in his database: a handle for finding the file again, and how large it is.

The Claude Files API stores the file, and the upload call in the Python SDK (0.124.0 or later, no beta header) returns an object with both values:

```python
import anthropic
from pathlib import Path

client = anthropic.Anthropic()

uploaded = client.files.upload(
    file=("report.pdf", open("report.pdf", "rb"), "application/pdf"),
)
# or: client.files.upload(file=Path("report.pdf"))
print(uploaded.id, uploaded.size_bytes)
```

The tuple gives the filename, the content and the content type, while the shorter alternative passes only a path. `uploaded.id` is the file ID, which later Messages API requests use as `file_id`. `uploaded.size_bytes` is the file's size in bytes, ready for the second database column.